Automating work across Postman collections, environments, workspaces and more by prompting AI is what the Claude marketplace listing for the Postman connector says users can do. The listing credits that capability to Postman's MCP server. Someone who keeps collections and environments in Postman and wants AI to handle work on them would find the connector under the name Postman in the Claude marketplace.